**Decision guide: where to look in the MCP Inspector web client**

The right tab depends on the question you are asking about your MCP server.

| Question | Tab |
| - | - |
| What did the client and server say in JSON-RPC? | Protocol |
| What status code or header came back over HTTP? | Network |
| What did my stdio server process print? | Console |
| What did my tool's UI submit or log? | Apps |

**Choose Protocol for message-level problems.** It pairs each request with its response, places notifications inline, groups MRTR rounds into one conversation, and renders spec errors by class.

**Choose Network when the server uses SSE or Streamable HTTP** and the fault may lie in the HTTP layer. You get status codes, bodies, and request and response headers. On a modern connection the standardized `Mcp-*` headers are highlighted and sentinel values decoded. To find a Server Card or AI Catalog request, look under the `discovery` category, which is listed beside `auth` and `transport`.

**Choose Console when the server is a stdio process.** This tab carries the connected process's `stderr`. Most stdio servers send their own diagnostics there.

**Choose Apps when the tool carries UI.** Such a tool is an MCP App, and the tab appears when the server exposes MCP App tools. It renders the app in a sandboxed iframe served from a separate port and exercises the `ui/*` bridge. The panels under the frame hold two records: the `ui/message` submissions that the view made and the `notifications/message` logs that it wrote.